A sync job that pushes instructions to many Bundles with the Claude Tag API, which is in beta and restricted to Claude Enterprise organizations, will fail on the Bundle used by the organization's on-call setup. Sending values identical to the stored ones doesn't avoid the failure. That Bundle is changed in claude.ai, as the message `bundle_id: the on-call bundle is edited in claude.ai` says. The response has status `400`, and its `error.details.error_code` is `bundle_on_call`.